# How to read the effective Claude Tag settings of a channel in Python

This procedure uses the Claude Tag API, a beta API for Claude Enterprise organizations, to show which settings actually apply to Claude in one Slack channel.

**1. Set up the key.** Put an Enterprise Admin API key in the `ANTHROPIC_API_KEY` environment variable. Auditing calls for the `read:claude_tag` scope and nothing more.

**2. Find the channel's ID.** The request takes an ID that begins with `slch_`, which you obtain through a lookup by Slack ID. If your organization uses a Slack Enterprise Grid, try the Grid's ID too. When neither lookup finds the channel, read its workspace with inherited values in its place.

**3. Retrieve the channel with inheritance turned on.**

```python
client = anthropic.Anthropic()

channel = client.beta.organization.claude_tag.slack_channels.retrieve(
    "slch_011CZkZmRt4vNq8sHbYw2KdX",
    include_inherited=True,
)

print(channel.settings.instructions)
```

Setting `include_inherited=True` is what makes the response show the settings that apply in the channel. The option is spelled `includeInherited` in the Java and PHP SDKs and `IncludeInherited` in C# and Go.

**4. Read the values and their origins.** The result has the type `slack_channel`. Under `settings` you find `enabled`, `instructions`, `model`, `environment_id`, `guest_policy` and `reply_mode`, and under `sources` you find the origin of each of those six. The `slack` object gives Slack's own `workspace_id` and `channel_id`, alongside the top-level `slch_` `id`.

**5. Check access separately.** A Bundle is a named set of access, such as connectors and repositories. No endpoint returns the Bundles of a given channel or workspace. To learn which ones apply, list each Bundle's targets, meaning its attachments to channels and workspaces.